Make is a plugin listed in the Claude marketplace, at claude.com/marketplace/plugins/make. Its listing describes it as a way to take recurring work that a user notices while working in Claude and turn that work into Make automations and AI Agents. Once created, the listing says, those automations and agents keep running in the cloud.